**Which user attributes does the Claude app in OneLogin need mapped, and where do I do it?**

Map the email address, in the Parameters tab of the Claude application in OneLogin. Add a field with these settings:

- Field name: `email`
- Value: `Email`

The value is OneLogin's Email field for the person, and SAML single sign-on sends it to Claude. Take note of the field you picked. If you also turn on SCIM provisioning, which lets OneLogin create, update, and delete users in Claude and is available on Enterprise plans and eligible Console organizations only, it has to use that same Email field. SAML and SCIM must send an identical email value.